A member who has turned on Chat and Cowork unified, meaning Cowork's features inside claude.ai chat, does not have that chat and Cowork usage counted under the `chat` or `cowork` product rows. The legacy cost report for Claude Enterprise organizations, `GET /v1/organizations/analytics/cost_report` (API key scope `read:analytics`), places it under the product value `chat_cowork_unified`. Filtering on that value works only where the feature is available.